An eval audit examines the real materials of an evaluation suite: its actual code, its config and its data. The README is not the object of inspection. This rule holds for every check applied to an eval for a Claude API application, whether the check concerns task design, harness design, metrics hygiene, grader design or the eval's ability to detect the change being sought. For each one, the auditor opens the implementation and the cases themselves.